**Exported a variable in `~/.zshrc`. Commands Claude runs in the Desktop Code tab don't see it. Fix?**

On macOS or Linux, whether it's `~/.zshrc` or `~/.bashrc` and whether the value is missing or wrong, go through these in order:

1. Start a new session and have Claude rerun the command.
2. Quit Claude Desktop, reopen it, and start a new session.
3. For a wrong value, see if the variable is also defined in a saved environment or the local environment editor. Correct it there and start a new session.
4. Put it in a saved local environment and start a new session from that environment.

Variables like `PATH`, `CLAUDE_CONFIG_DIR`, and `API_TIMEOUT_MS` have their own instructions that replace step 4. Check the session's version too, because Claude Code before v2.1.304 doesn't pass exported variables to commands.